**Claude Academy**

Claude Academy is a learning site found at academy.claude.com. Its content comes from Anthropic's education team and takes three forms: courses, tutorials, and use cases. These are free. The aim of the site is to teach people to use AI safely, effectively, and with intention.

The material falls into two broad groups, and the difference between them helps a new learner decide where to begin.

The first group is organized by product. Five Anthropic products are covered:

- Claude
- Claude Cowork
- Claude Code
- Claude Tag
- Claude Platform

A person who already works with one of these products, or plans to adopt one, can use this group to go deeper with it.

The second group is AI Fluency. These courses teach mindsets and mental models that are meant to hold up as models and features change. The group includes "AI Fluency: Framework and foundations", "AI capabilities and limitations", and "Building effective human-agent teams", the last of which is in beta.

Consider two learners. One has just started using Claude Code and wants to get better at it, so the product material on Claude Code is the natural entry point. The other wants an understanding of AI that stays useful after the next round of model and feature changes, which is the purpose of the AI Fluency courses. A learner with both goals can draw on both groups, since Anthropic's education team offers them free on the same site.